The description of customer-inquiry-intake, a skill in the Claude for Manufacturing plugin that reads customer requests for quotation (RFQs), lists the kinds of remarks that should bring it into use. They are "an RFQ came in," "can we quote this," "should we bid this job," "read this inquiry," and "what's missing from this RFQ?" The phrases cover the arrival of a request, the question of whether to bid, and the search for gaps in what the customer sent.